Anthropic's webinar "Unified Claude: Security and admins Q&A session" lists four things that attendees will learn:

- How unified Claude simplifies the governance experience for admins.
- Why unified Claude makes it easier for end users to use Claude for work.
- How to run a security review for the unified Claude experience.
- What the rollout timeline is, and what organizations can do now to prepare.

The session is on demand and concerns the migration away from the separate chat and Cowork experience.